**I figured a fallback credit token and a resumption token were interchangeable, so one should cover the other. The API disagrees. What am I missing?**

They aren't interchangeable. A fallback credit token comes from a request that was sent without Resumable Messages, the Claude API beta that resumes a turn from a resumption token. When a request carries a fallback credit token but no resumption token, the API can answer with a 400 `invalid_request_error` whose `error.details.error_code` is `resumption_token_required`.

Looking for a resumption token isn't the fix here. The original request didn't use Resumable Messages, so the retry that carries its fallback credit token should match it: leave `resumption` out of that retry as well.